**Q: My wrapper parses Claude Code's JSON output and trusts `result` whenever `subtype` is `"success"`. Yesterday it treated a rate limit failure as Claude's reply. Why?**

`subtype` is the wrong field to test. When an API error, such as a failed sign-in or a rate limit, ends a `claude -p --output-format json` run, `subtype` still reads `"success"`. The field that signals the failure is `is_error`, which is `true` in that case.

Check `is_error` first and use `result` as Claude's answer only when there was no error:

```bash
claude -p "Summarize this project" --output-format json \
  | jq -r 'if .is_error then "run failed" else .result end'
```

That order keeps a script from passing an error along as though Claude had answered.